# Side by side: the repository resource and the GitHub MCP server in Claude Managed Agents

Two separate mechanisms connect a Claude Managed Agent to GitHub, and generating pull requests takes both.

| | `github_repository` resource | GitHub MCP server |
|---|---|---|
| Provides | Filesystem and git access only | Tools such as `create_pull_request` |
| Declared in | `resources` on the session | `mcp_servers` and `tools` on the agent |
| Credential | `authorization_token` | OAuth credential in a vault |
| Credential supplied through | The resource entry | `vault_ids` on the session |

The workflow crosses from the left column to the right. The agent edits files in the mounted repository, pushes its branch with `bash` (a git proxy authenticates the push using `authorization_token`), then calls `create_pull_request` (the vault authenticates that call).

In TypeScript, the agent on `claude-opus-5-6` declares the server with no auth:

```ts
const agent = await client.beta.agents.create({
  name: 'GitHub Agent',
  model: 'claude-opus-5-6',
  mcp_servers: [
    { type: 'url', name: 'github', url: 'https://api.githubcopilot.com/mcp/' },
  ],
  tools: [
    {
      type: 'agent_toolset_20260401',
      default_config: { enabled: true, permission_policy: { type: 'auto' } },
      configs: [
        { name: 'web_fetch', enabled: false },
        { name: 'web_search', enabled: false },
      ],
    },
    { type: 'mcp_toolset', mcp_server_name: 'github' },
  ],
});
```

The `mcp_server_name` value matches the server's `name`. The session then brings the vault and the repository together:

```ts
const session = await client.beta.sessions.create({
  agent: agent.id,
  environment_id: envId,
  vault_ids: [vaultId],
  resources: [
    {
      type: 'github_repository',
      url: 'https://github.com/owner/repo',
      authorization_token: process.env.GITHUB_TOKEN,
      checkout: { type: 'branch', name: 'main' },
    },
  ],
});
```

`GITHUB_TOKEN` is the repository clone token, and it is a different thing from the MCP credential in the vault.